**`linked_organization_spend_limit_reached` as it appears in a response**

`linked_organization_spend_limit_reached` is a linked billing error code (Claude Platform OAuth, beta), and it shows where such codes sit in a `/v1/messages` refusal from the Claude API:

```json
{
  "type": "error",
  "error": {
    "type": "billing_error",
    "message": "...",
    "details": {
      "error_code": "linked_organization_spend_limit_reached"
    }
  }
}
```

The code is nested under `error.details`, next to `error.type` and `error.message`. Not every refusal has one. The linked billing `401` and `503` errors come without an error code, so recognize those by HTTP status and `error.type`.